**New to MCP events here. My server has to join a Slack channel when someone starts watching it and leave afterward. Where does that code go?**

It goes in subscription lifecycle hooks. The non-normative server SDK guidance of SEP-3415 (MCP Events Extension, created 2026-10-05) provides them for upstreams that must be configured per subscription. In the example Python SDK, `on_subscribe` sets up the upstream listener and `on_unsubscribe` tears it down:

```python
@server.on_subscribe("slack.message")
async def on_subscribe(context, arguments, subscription_id):
    await slack.join_channel(arguments["channel"])

@server.on_unsubscribe("slack.message")
async def on_unsubscribe(context, arguments, subscription_id):
    await slack.leave_channel(arguments["channel"])
```

Each handler receives `context`, the subscription's `arguments` and its `subscription_id`. The SDK calls these hooks in all delivery modes (poll, push and webhook), so you write the setup and teardown logic once. Make `on_subscribe` idempotent, since it fires again for poll subscriptions after a server restart.